**Does picking another model take self-hosted memory out of beta?**

Switching models changes nothing about the release stage. Whether an agent runs on `claude-sonnet-5-6`, `claude-haiku-5-5` or another supported model, giving it memory files inside a sandbox on your own infrastructure remains a beta capability. The feature in question is memory stores in self-hosted sandboxes, and you reach it on the Claude API through Claude Managed Agents, sending the `managed-agents-2026-04-01` beta header.